A new Claude Tag session rereads whatever messages remain in Slack. For that reason, a user in a Claude Enterprise organization whose message was denied by Inference hooks, which pass requests to the organization's security server for a verdict, has to clean up Slack before restarting. The denied message gets edited, or deleted when it is a reply. Only afterward does the user post the restart command, with no other text, in the thread or at the top level of the channel where Claude had been answering. That command is `@Claude !restart`.